With ten minutes before a leadership meeting, a startup's chief of staff needs the gist of newly generated brand guidelines and cannot read them through. The guideline-generation skill in Tribe AI's Brand Voice plugin for Claude Cowork tells Claude to summarize key findings when it presents results, a step that follows the quality check.

The summary covers three things. It gives the total sections generated with a confidence breakdown, drawing on the high, medium or low score assigned to each section. It names the strongest voice attribute and the most effective message. It also states the number of open questions, if any; these are ambiguities that could not be resolved and need a decision or confirmation from the team. From that summary she can report what was produced, how well supported it is and how many questions remain.